Tracing a preserved-thinking break on the Claude API back to harness code means finding the moment when already-sent content was rewritten. On models such as Claude Fable 5.2, an edit to the system prompt, tool set or earlier messages invalidates the thinking blocks that follow it. Walk through the conversation's logged requests in order and stop at the one whose hash differs: that request comes after the edit. The logged value is the client-side digest of `system`, `tools` and `messages`.